What began as one Claude call in a warehouse inventory checker has grown into a `while` loop in TypeScript that sends a request, runs whatever tool is needed, and sends another. The developer now spends more time on the loop than on inventory.

This follows from the level she is working at. Anthropic's client SDKs, the `ant` CLI and the libraries are for calling the Claude API yourself: the developer sends each request and handles each response.

Three products sit higher up and provide the agent loop, tool execution and runtime: Claude Code, the Claude Agent SDK and Claude Managed Agents. For her checker, the Claude Agent SDK builds an agent that runs in a process she operates, while Claude Managed Agents runs it in Anthropic's managed infrastructure. Single request-and-response features can stay on the TypeScript SDK.